**Why does `predefined_agents` show up twice in the Claude Managed Agents `multiagent_20261001` block? Is one an alias?**

They are two independent lists of agents you have already created, and they serve different callers. `subagents.predefined_agents` is the roster, meaning the agents your agent delegates tasks to directly. `workflows.predefined_agents` names the agents available to a workflow run, the background execution of a multi-agent program that your agent writes. Each list holds up to 20 entries, and both accept the same entry forms.

```python
multiagent={
    "type": "multiagent_20261001",
    "subagents": {"type": "enabled", "predefined_agents": [...]},
    "workflows": {"type": "enabled", "predefined_agents": [...]},
}
```

This Python block belongs to the beta API, whose `managed-agents-2026-04-01` header the SDK sets for you. It isn't available on Amazon Bedrock, where `multiagent` takes only the `coordinator` type.